**Q: I found a file called authorization-patterns.md in the Zoom plugin for Claude. Is that documentation of how Zoom checks permissions on its own servers?**

No. The file `skills/general/references/authorization-patterns.md` belongs to the Zoom plugin, a partner-built plugin in the GitHub repository anthropics/knowledge-work-plugins, and it describes code for your side of the integration. Its subjects are permission validation middleware and role-based access control for Zoom API integrations. A note near the top calls them "implementation patterns for YOUR application" and says they "are not Zoom's internal authorization mechanisms." Treat the file as a set of examples showing how to structure authorization logic in your own backend when that backend calls the Zoom API.